Only one case falls outside the general rule on zero data retention (ZDR) for Claude Managed Agents, and it has two conditions: Managed Agents is self-hosted, and it is under Legacy ZDR. In every other case, Managed Agents is not eligible for ZDR. The same rule holds for Managed Agents webhooks, the beta feature that delivers event notifications on the Claude API and Claude Platform on AWS.